**How to Use TypeScript LSP in Claude Code**

These steps cover the TypeScript LSP plugin, which supplies Claude Code with a language server (a background component that analyzes code) for TypeScript and JavaScript.

1. **Install the plugin.** After installation, no separate activation step is needed: the plugin switches on automatically whenever the work involves TypeScript or JavaScript files.

2. **Work in a supported file.** The plugin covers all major TypeScript and JavaScript file types. The extensions it names include .ts, .tsx, .mts and .cts on the TypeScript side, and .js, .jsx, .mjs and .cjs on the JavaScript side.

3. **Let the language server run.** While you work, the server operates in the background and provides real-time code analysis.

4. **Ask Claude in plain language.** Requests like the following draw on the plugin:
   - "go to the definition of this function"
   - "find all references to this variable"
   - "check for type errors in this file"

Each of these requests lines up with one of the plugin's features. The first uses go-to-definition, the second uses find references, and the third uses real-time error checking. Although the third request names one file, the plugin's navigation and error checking extend across the entire project, so a search for references to a variable is not limited to the file that happens to be open.